**Does this Managed Agents agent need an update?**

Code that syncs a desired configuration to a Claude Managed Agents agent has to decide when an update is due. Comparing whole objects can report a difference where none of your own settings changed. Restrict the check to the fields that your code sets, and ignore the others. The extra content comes from the read of the agent, which can include fields you never supplied and defaults for values you left out.